Whether Claude reviews your uncommitted changes can depend on whether a watch (Claude's continued work on a pull request from your Claude Code session) is able to start. Where one can't start, the uncommitted changes are part of the review. In every other case they're left out of it, and commits that you haven't pushed may be sent along the next time that Claude pushes. This applies on an already open pull request, after `/ship` reports `/ship didn't commit your uncommitted work`.